A product owner and her engineers agree on a reliability goal of 99.9 percent over thirty days, with an early warning level at 99.95 percent. An engineer is asked to record the goal in Datadog through the API.

Datadog tracks such goals as SLOs. The `datadog-api` skill in Anthropic's claude-tag-plugins repository gives three possible values for an SLO's `type`: `metric`, `monitor` or `time_slice`. The goal goes into the thresholds, an array in which each entry has a timeframe, a target and a warning level:

```json
[{"timeframe":"30d","target":99.9,"warning":99.95}]
```

The engineer creates the SLO with `POST /api/v1/slo`. If the team later changes the target, `PUT /api/v1/slo/{id}` updates it, and `DELETE /api/v1/slo/{id}` deletes it.